`disableParallelToolUse` and `DisableParallelToolUse` are SDK spellings of one Claude API field, `disable_parallel_tool_use`. The form with a lowercase first letter belongs to the Java and PHP SDKs. The form with a capital first letter belongs to the C# and Go SDKs. Under either name the field is part of `tool_choice`, and setting it to `true` turns off parallel tool use, the default behavior that lets Claude call multiple tools in one response.